The number of input transcripts drives how long a dream takes in Claude Managed Agents, and typical runs range from minutes to a few hours. Dreams (research preview) curate an agent's memory store in the background, so the create call does not hand back a finished result. Code that needs the outcome checks the job by ID until it leaves `pending` and `running`, reading `dream.status` and `dream.usage.input_tokens` along the way. In Python, the method for each check is `client.beta.dreams.retrieve`:

```python
while dream.status in ("pending", "running"):
    time.sleep(10)
    dream = client.beta.dreams.retrieve(dream.id)
    print(dream.status, dream.usage.input_tokens)
```